Marcus has managed a warehouse for years and knows the returns process by heart, but he explains it out of order. He jumps from refunds to inspection to labels, and the new hire taking notes ends up with a tangle.

Claude Whiteboards can take that explanation as it comes. It is a shared board for thinking with Claude, in beta on Pro, Max, Ultra, Team, and Enterprise plans, and it accepts a dictated brain dump such as a plan, a list of options, or a messy process. Marcus speaks the whole thing into the chat box and sends it.

Claude then groups related ideas, puts the steps in order, and connects the ones that depend on each other. If Marcus says refunds wait on inspection, that dependency is the kind of link Claude draws. He can also type or sketch instead of speaking.